# Reply to a bug report: blank summaries in a job that doesn't stream

**Report:** "Our nightly job calls Claude Sonnet 5.6 through the Claude API with `display: "summarized"` and no streaming. Some responses have a `thinking` block whose `thinking` field is an empty string. We assumed that only streams could lose a summary."

**Reply:** An empty field is valid here, and it isn't limited to streaming. With `display: "summarized"`, the `thinking` field holds a summary of the reasoning. Claude Sonnet 5.6 and Claude Opus 5.6 deliver that summary only after the reasoning in the block has ended. When a refusal, an error or a limit such as `max_tokens` cuts the reasoning short, the block ends up without a summary, for non-streaming and streaming requests alike.

Switching the job to streaming wouldn't capture a partial summary. On these two models, no request setting makes the summary stream during thinking. A stream with `display: "summarized"` stays without text for a while, and the summary follows in `thinking_delta` events.

Interruptions aren't the only cause. A response that ends normally can also lack a summary, so the job has to tolerate the empty string every time. This Python fragment works on the response's `content` as plain dictionaries:

```python
for block in content:
    if block["type"] == "thinking":
        print(block["thinking"] or "(no summary)")

messages.append({"role": "assistant", "content": content})
```

The placeholder goes to the log only, and the last line returns `content` unchanged. A block's `signature` holds the full thinking in encrypted form, so a block that has one is still valid without a summary. Send it back as usual instead of filtering it out.